**The fix for my error points at a single async call. Do I need to convert the other five too?**

No. When a fix names one call, convert that call and leave the rest alone. Conversion means turning an async call into an ordinary call that has exactly one final result, and some Messages API async tool errors are resolved this way. A fix that names no particular call applies to the conversation's async calls generally.

On a message thread, edit your own copy of the conversation, then replay it in a new create request. Expect the edits to invalidate the prompt cache from the first edited message on; with thinking blocks in responses, they can also fail the prefix check.